The Healthcare MCP Tool Reference is a quick reference guide that comes with the Prior Authorization Review Skill, a Claude Code skill in Anthropic's anthropics/healthcare GitHub repository. It lives at `plugins/healthcare/skills/prior-auth/references/tools.md` and covers four MCP connectors: Clinical Trials, CMS Coverage, ICD-10 and NPI. Each connector gets a table that lists its tools by name alongside their purpose.